Whether a Claude Managed Agents agent can define unsaved inline agents when spawning session threads, and whether a workflow run's plan can define them, are shown in Terraform with the same shape. Each setting has a `disabled` block and an `enabled` block, both without attributes. The Anthropic Terraform provider names this setting `inline_agents` and nests it under `subagents.enabled` and `workflows.enabled` of `multiagent.multiagent_20261001` in the `anthropic_beta_agent` data source.